A `latest` reference to a Skill resolves to that Skill's newest Skill Version. Every Skill holds one version at minimum, so an ID for the newest one always exists. Terraform users of Anthropic's beta provider, `anthropics/anthropic`, can see that ID by reading the `anthropic_skill` data source, where it is exposed as the read-only attribute `latest_version_id`.

```hcl
output "what_latest_resolves_to" {
  value = data.anthropic_skill.example.latest_version_id
}
```